The `mcp-proxy` container in the Claude Platform MCP tunnels quickstart (research preview) receives two read-only mounts: its config at `/etc/mcp-gateway/config.yaml` and the host's `./data` folder at `/data`.

```yaml
mcp-proxy:
  image: us-docker.pkg.dev/anthropic-public-registry/images/mcp-proxy@sha256:d243d30642d39857a0579e465cb3b9bf3ae7c1141e83143bb6856777a31467a5
  volumes:
    - ./config/mcp-proxy.yaml:/etc/mcp-gateway/config.yaml:ro
    - ./data:/data:ro
```

The config's `tls.cert_file` (`/data/tls.crt`) and `tls.key_file` (`/data/tls.key`) point into that second mount. The proxy image is pinned by sha256 digest, and so is the `cloudflare/cloudflared` image used by the other tunnel container.